Omar is building a tutoring site with a Go backend. He has created an agent session and now needs to pass something into it from his server, then load what has happened in it when a student returns to the page.

Session events in the Anthropic Go SDK serve both needs, through beta methods under `client.Beta.Sessions.Events`. `Send` delivers events to a session with POST /v1/sessions/{session_id}/events, and `List` reads the session's events with GET on the same path.

```go
// sendParams is an anthropic.BetaSessionEventSendParams
sent, err := client.Beta.Sessions.Events.Send(ctx, sessionID, sendParams)

// listParams is an anthropic.BetaSessionEventListParams
page, err := client.Beta.Sessions.Events.List(ctx, sessionID, listParams)
```

`Send` returns `*anthropic.BetaManagedAgentsSendSessionEvents`. `List` returns `*pagination.PageCursor[anthropic.BetaManagedAgentsSessionEventUnion]`, a cursor-paginated page of events. Both take the session's ID right after `ctx`.